Before saying whether a Claude API latency lever is available, what parameter it takes, what its limits are or what it costs, the lever's live documentation page is fetched, and dollar amounts need the live pricing page. Fetches can fail, and the failure is then stated openly. Where a stored reference holds the same facts, such as one on prompt caching, it can be used instead, with its facts marked "cached, not verified".